Batch work on bundle items, collection items, order shipping items and variants is covered in one Claude marketplace plugin by `batch_bundle_items`, `batch_collection_items`, `batch_order_shipping_items` and `batch_variants`. Other store tasks appear in the same tool list as `cancel_order`, `change_customer_balance`, `create_address` and `create_bundle`. These tools belong to the plugin for Subbly, which its listing calls an all-in-one ecommerce platform.